**Q: We run Claude Code through Bedrock and want to choose which service tier our requests use. Is there a setting for that?**

There is an environment variable. Claude Code 2.1.122 (April 28, 2026) added `ANTHROPIC_BEDROCK_SERVICE_TIER`, which selects a Bedrock service tier and accepts three values: `default`, `flex` or `priority`. Claude Code sends your choice to Bedrock as the `X-Amzn-Bedrock-Service-Tier` header.

To pick the `flex` tier, for example, set the variable before starting a session:

```bash
export ANTHROPIC_BEDROCK_SERVICE_TIER=flex
claude
```

Swap in `priority` or `default` for the other tiers. You need version 2.1.122 or later, which `claude --version` will confirm.